**Q: Body size and timeout values for an ingress in front of self-hosted Claude Managed Agents on Kubernetes?**

For the load balancer or ingress that terminates TLS ahead of the `cma-server` Service, accept request bodies up to 32 MiB. Deployments that use the Files API need higher limits for uploads.

There are two read timeouts. The default is 2 minutes, and Git requests get 10 minutes. Identify Git requests by path, using this pattern:

```text
^/cma-[a-z]+/git/
```

A single 2-minute timeout across every route therefore doesn't meet the requirements. Add a separate rule with the 10-minute value for paths that match the pattern.